A marine biologist had been running her analyses in a separate science app from Anthropic, and a colleague told her that the app was going away. She wanted to know whether the tool itself was ending or only moving.

The tool is Claude Science, which was in beta. On December 2, 2026, Anthropic's Claude changelog announced that access to Claude Science was rolling out inside Claude, both on the web and in the Claude desktop app. The same entry said that access through the standalone Claude Science app would close. Her route to the tool would change: instead of opening a separate application, she would reach Claude Science from Claude itself, in a browser or in the desktop app, after adding the Claude Science plugin.